Step 4 of the clinical-trial-protocol skill, published in Anthropic's anthropics/healthcare repository, follows a fixed sequence. First it verifies that Step 3 is complete. Next comes the sample size calculation. It then reads the protocol template, taken from metadata, along with the shared guidance, and synthesizes the operational and statistical content for Sections 8-11. After that it writes the output files. Its last action is to update the protocol metadata and the intervention metadata.